An e-commerce operator kicked off several image and video generations in the evening and shut his laptop. The next morning he wonders whether the work is lost, or whether the download links have lapsed.

Neither should be the case with the QuickDesign CLI. Job state does not live on his machine; it lives in the BFF, QuickDesign's backend, in the `ugc_video_jobs` and `image_generation_jobs` tables. That is why a job can be left for hours and picked up later. QuickDesign's README also states that result URLs, which are on R2 storage, don't expire. With the ids he saved, he resumes each job and downloads it:

```bash
quickdesign video wait <provider> <jobId> -o ./out.mp4
quickdesign image wait <requestId> -o <path>
```